# Troubleshooting: `tasks/cancel` succeeded but the MCP task has not changed

**Applies to:** clients of the Model Context Protocol (MCP) Tasks Extension as designed in SEP-2663, created 2026-04-27. That proposal is Final and historical, and the current MCP specification holds the authoritative requirements.

**Symptom 1: the cancel response contains no task.**
Client code written for the `2025-11-25` design of tasks may look for one, because `tasks/cancel` in that design returned a task describing the state immediately after the cancellation attempt. SEP-2663 reduces the response to an acknowledgment. In many applications a separate worker decides whether and when to honor a cancellation, so the returned object would often just repeat what the next `tasks/get` shows. The request is a signal and not a state query.

*Fix:* stop reading status from the cancel response and call `tasks/get`.

**Symptom 2: a `tasks/get` sent right after the acknowledgment shows the old status.**
This is permitted. The server can record the request and respond before the worker transitions the task, so the acknowledgment carries no strong-consistency guarantee.

*Fix:* keep polling with `tasks/get` and take the status from there. Do not mark the task as stopped because an acknowledgment arrived.

**Symptom 3: the cancel call returns an error instead of an acknowledgment.**
Ack-only describes the success path, where the server avoids a synchronous read of task state. It does not hide problems that the server can detect when the request arrives. Servers SHOULD return errors for clearly invalid `tasks/cancel` and `tasks/update` requests, such as those naming an unknown `taskId`, for which the code is `-32602` (Invalid params).

*Fix:* check the `taskId`. Because this is a SHOULD for those two methods, a server might not report it there, whereas `tasks/get` MUST return that error for an invalid or nonexistent `taskId`.